**Q: I'm new to this and a bit nervous about pasting tokens into config files. If my company uses the Idira Secure AI Agents plugin with Claude, where do the keys for our MCP servers and databases end up living?**

They stay with Idira. In Palo Alto Networks' Idira Secure AI Agents plugin, Idira takes care of sign-in and holds the credentials itself. The credential types named are PAT, OAuth and API key. The result, according to the plugin's marketplace listing, is that nothing sensitive sits in Claude's configuration or on a user's laptop. Claude gets to the registered servers and databases through the Idira Identity Broker, the plugin's governed connection path, while the secrets remain on Idira's side.